A reseller registering a client company as a Claude API user profile has to mark it differently from an individual who uses the platform's own product. The company gets the value `passthrough`; the individual end-user gets `application`, which new profiles receive when nothing is specified. Both values belong to the `access_type` parameter sent to `POST /v1/user_profiles`. Callers on the legacy `user-profiles-2026-03-24` beta header will not find that field on the returned profile.

```json
{ "access_type": "passthrough" }
```